Multiagent orchestration covers the ways in which the agent of a Claude Managed Agents session can involve others. It can hand work to other agents acting as subagents, hand work to agents in workflows, and consult an advisor model. Dynamic workflows are part of this feature. A dynamic workflow is a program that the agent writes, which runs many agents in the background and combines their results.